`${DD_API}` is the base URL for all Datadog REST API requests in the endpoint reference of the datadog-api skill (Anthropic's claude-tag-plugins repository). On the US1 site it is `https://api.datadoghq.com`. An organization on another site substitutes its own: `us3.`, `us5.`, `datadoghq.eu`, `ap1.`, `ap2.` or `ddog-gov.com`. Requests carry these headers:

```
DD-API-KEY: ${DD_API_KEY}
DD-APPLICATION-KEY: ${DD_APP_KEY}
Content-Type: application/json
```

The application key is required for nearly all listed endpoints, and the content type goes on any request with a body.